**Keeping Desktop's policies in effect when you first deploy managed settings**

Claude Desktop passes policies to Claude Code for sessions in its Code tab, and an administrator wants those to stay in effect after blocking Desktop's own tools. Blocking is done with deny rules for Desktop's MCP servers in managed settings. If the machine has no managed settings yet, the deny rules need one companion so that Claude Code goes on applying what Desktop hands it. That companion is `parentSettingsBehavior` with the value `"merge"`.